An IT lead at an engineering firm assigned Claude for Word to all staff in the Microsoft 365 Admin Center, yet people report that nothing shows up in Word. His firm switched off staff access to Microsoft's add-in store long ago and intends to keep it that way.

That setting is a likely explanation. In organizations that have disabled "Let users access the Office Store", admin-deployed add-ins such as Claude for Word may not appear for users. The workaround is to deploy with the custom manifest, an XML file that an administrator uploads to the Admin Center in place of the store listing. He downloads it from https://pivot.claude.ai/manifest-word.xml, saves it to a secure location, and uses that file for the deployment.